**Tab completion for `!` commands in Claude Code: does it exist? I'm on Windows.**

It does, in two forms. Shell mode, entered by prefixing your input with `!`, offers history-based autocomplete: type part of a command and press `Tab` to complete it from earlier `!` commands in the current project.

It also offers live file path autocomplete. Type a token that contains a forward slash, such as `./src/` or `~/`, and a dropdown lists matching files and directories. Press `Tab` to accept one:

```bash
! ls -la ./src/
```

On Windows, use forward slashes for these paths too, since the dropdown appears for tokens containing a forward slash.